A platform engineer at a travel booking company manages infrastructure settings from scripts. She wants one more script that sets a company-wide Claude budget baseline and a separate baseline for the data science group, but she can't find the call for it.

The Spend Limits API for Claude Enterprise organizations has no such call. It writes only per-user overrides, meaning caps set on individual members through `POST /v1/organizations/spend_limits`. Default spend limits for a seat tier, a group, or the whole organization are configured in claude.ai Organization settings.

The work therefore splits in two. Set the company and data science baselines in claude.ai Organization settings. Script the individual exceptions through the API, using an Enterprise Admin API key with `write:spend_limits`. With `read:spend_limits`, her script can also read the limit that applies to each member from `GET /v1/organizations/spend_limits/effective`.